You listed agents through the API as a check before allowing hosts for beta workload authorization grants, which get agents OAuth tokens on self-hosted Claude Managed Agents. What the server's `info`-level log shows for that call determines the next move:

* No line, or a status other than `200`: fix the log level or the call, then retry.
* A line containing `workspace`: don't continue, because other hosts could be opened. Your release archive's documentation has rules for `config.mcp.allowed_hostnames` for this case.
* `200` and no `workspace`: continue.

The entry to look for is the `request` line for `/v1/agents`.